# How to Keep a Zoom App's Access Token Current

These steps follow the Zoom Apps SDK OAuth reference in the Zoom plugin for Claude.

**Read the token response.** The Zoom token endpoint returns `access_token`, `token_type` with the value "bearer", `refresh_token`, `expires_in` with the value 3600 (seconds), and `scope`, for example `zoomapp:inmeeting`. An access token lasts 1 hour.

**Record the expiry.** The reference's example `/auth` route first rejects a request whose `state` does not match `req.session.state`, answering HTTP 403 "Invalid state" as CSRF protection. After exchanging the code, it saves the tokens with an absolute expiry time:

```javascript
req.session.tokens = { access_token, refresh_token, expires_at: Date.now() + expires_in * 1000 };
```

**Pick a store.** The suggested pairings are a session cookie for simple single-server apps, Redis for multi-instance production servers, Firestore for serverless apps on Firebase, and an encrypted database for complex apps with user accounts.

**Refresh.** Send the refresh token to the same endpoint that issued it, authenticating with the credentials in `ZOOM_APP_CLIENT_ID` and `ZOOM_APP_CLIENT_SECRET`:

```javascript
async function refreshTokens(refreshToken) {
  const response = await axios.post('https://zoom.us/oauth/token', null, {
    params: {
      grant_type: 'refresh_token',
      refresh_token: refreshToken
    },
    headers: {
      'Authorization': 'Basic ' + Buffer.from(
        `${process.env.ZOOM_APP_CLIENT_ID}:${process.env.ZOOM_APP_CLIENT_SECRET}`
      ).toString('base64')
    }
  });

  return response.data; // { access_token, refresh_token, expires_in }
}
```

**Save the new refresh token.** A Zoom refresh token can be used once. The data that `refreshTokens` returns includes a new `refresh_token`, which is the one to send at the next refresh.